**New to Claude Code here. It turns out I can't use ultrareview on my setup. Am I stuck with no review at all?**

You still have one. When ultrareview (the research-preview cloud review started with `/code-review ultra`) can't run, use the plain command, which reviews your changes locally:

```text
/code-review
```

This fallback covers situations such as an organization with Zero Data Retention enabled or with the **Allow self-hosted environments** setting turned on, where ultrareview is blocked.

The tradeoff is that ultrareview uses a larger fleet of reviewer agents in a cloud sandbox and independently reproduces and verifies every finding it reports. A local `/code-review` can miss issues that this larger parallel fleet would surface.